**I'm new to this field. Where does Vanta think AI in compliance is heading, and what does "shift-left" mean in its plans?**

In Vanta's Claude case study, VP of Engineering Iccha Sethi described generative AI in compliance and security this way: "This represents a shift-left approach, where compliance merges with security to become real-time and proactive." The idea is that compliance becomes part of development instead of a retroactive burden. Sethi said Vanta was exploring how to expand its Model Context Protocol (MCP) server integration to consumer-facing APIs and existing developer tools. "We envision workflows where agentic coding tools could automatically fetch remediation instructions or highlight compliance issues needing attention," she said. These were things Vanta was exploring and envisioning at the time of the case study.